**An internal wiki search whose answers point back to the wiki**

A team already runs its own lookup over an engineering wiki and wants Claude's replies to cite the pages that the lookup returned. The retrieval stays on the team's side; what changes is how the hits are sent to the Claude API. Each hit travels as a `search_result` block. The team can place those blocks in a user message, or return them inside a tool result when the lookup runs as a tool. Either placement is accepted, and in Go the citations are read from `TextBlock.Citations` on the response.